An in-house litigator at a shipping company wants Claude's write-ups to rate cases the way his employer would, yet he has never drawn up a rating grid. Two questions in Pillar 1 of the in-house path of `/cold-start-interview`, the setup skill of the litigation-legal plugin (GitHub repository anthropics/claude-for-legal), address this.

The first is risk appetite: in a sentence, how does this company approach litigation? The answer feeds `/matter-briefing` and `/portfolio-status`, and it sets how conservative or aggressive every matter briefing is when calling a matter's risk tier.

The second is severity × likelihood. The skill has Claude offer a default 3×3 with severity bands (dollar and non-dollar triggers) and likelihood bands. For someone with no articulated framework, the scripted reply is: "Fair. A lot of counsel don't. Want to sketch now, or leave the default?"